**Q: Building against the Zoom Meeting SDK for Windows, I get unresolved external symbol "InitSDK". That's a linker problem rather than a missing DLL, isn't it?**

It is. The Zoom plugin's Meeting SDK Windows reference, in Anthropic's knowledge-work-plugins repository, gives the cause as `sdk.lib` not being linked. Two linker settings in the Visual Studio project fix it. First, add the SDK's library folder to **Additional Library Directories**:

```
$(SolutionDir)SDK\$(PlatformTarget)\lib
```

Second, add the library itself to **Additional Dependencies**:

```
sdk.lib
```

A missing DLL produces a different error, "sdk.dll not found", which appears when the app runs and has its own fix.